Who operates the browser when Claude fills in a form or reads a webpage as part of an agent? The developer's application does. It drives a browser under its own control and sends Claude what that browser shows, in the form of screenshots or page state. This division of labor, where Claude requests actions and the application runs the browser, is how the browser use tool (`browser_toolset_20260801`) works on Claude Platform.